**Long-running and hybrid sessions (patterns 2 and 3) for a Claude Agent SDK agent**

Long-running and hybrid sessions are patterns 2 and 3 in the Claude Agent SDK hosting guide. In them a process holds or rehydrates conversation state across turns. The Python HTTP server `server.py` in the Claude Cookbook notebook "Hosting your agent" implements this shape by combining `resume=`, which continues a session saved on disk, with the `/data` volume. Tier 1b (Docker), tier 2 (Modal) and tier 3 (Kubernetes) all serve it. They differ only in who keeps the process alive and how callers reach it.